`k12-lesson-differentiation`, a Claude for Teachers skill, tells Claude to look for the teacher's state before making any call to the Learning Commons Knowledge Graph, a connector for academic standards. Signals include statements like "I teach in [state]", state-specific standard code formats (TEKS, SOL, OAS/PASS, MA, CA/HSS, CA/CCSS) and state agency domains such as tea.texas.gov in a lesson URL. A detected state is passed in every `find_standard_statement` call as:

```
jurisdiction="<state>"
```

All output then uses state framework codes rather than national proxies.